**Handling streamed events from a Claude Managed Agents session**

*Streaming works, but which events hold the agent's text, which show tool calls, and how do I know when to stop reading?*

Branch on `event.type`. In Claude Managed Agents (beta), `agent.message` carries blocks in `event.content`, and text blocks hold their words in `block.text`. An `agent.tool_use` event names the tool in `event.name`, for example `write` or `bash`. When `session.status_idle` arrives, the agent has finished and you break out of the loop. This Python SDK code runs inside the `with client.beta.sessions.events.stream(session.id) as stream:` block, after the user message is sent:

```python
for event in stream:
    match event.type:
        case "agent.message":
            for block in event.content:
                if block.type == "text":
                    print(block.text, end="")
        case "agent.tool_use":
            print(f"\n[Using tool: {event.name}]")
        case "session.status_idle":
            print("\n\nAgent finished.")
            break
```

Checking `block.type` first ensures that only text blocks get printed.